**Q: I took my Cardputer home after the event. It tries to join a WiFi network called `cardputer` at startup, so I assume it will hang at boot now that the network is gone?**

No, it won't hang. The `main.py` in the Claude Buddy bundle, installed by the m5-onboard skill of Anthropic's cwc-makers plugin, does try a hard-coded event WiFi (SSID `cardputer`) on every boot and shows the result on the LCD before the launcher menu appears. That connection is best-effort, though, and the launcher always continues even when it fails.

For use outside the event, the skill gives two options. Edit the credentials, which live in `buddy/device/wifi_event.py`, or remove the `_connect_wifi_with_splash()` call from `main.py`.